An investor relations lead at a fitness app company needs a quick profile of each rival and a clear account of how each one pitches itself. Two sections of a brief from the competitive-brief skill, in Anthropic's product-management plugin (anthropics/knowledge-work-plugins), supply these.

The Competitor Overview covers three things for each competitor. The company summary gives founding, size, funding or revenue if public, and target market. Product positioning records how the company describes itself and who it targets. Recent momentum lists launches, funding, partnerships and customer wins.

The Positioning Analysis then examines how each competitor positions itself on four points: target customer, category claim, key differentiator and value proposition. She should expect funding or revenue figures only where they are public. To get both sections, she runs `/competitive-brief` with the competitors she wants covered.